On a whiteboard at a coworking chain, a developer has sketched an idea: boil every membership agreement down to a short digest with Claude, then let Claude pick the digests that best match a manager's question. Before writing it from scratch, she would like to see working code.

Her idea has a name, summary indexed documents. It is an advanced approach to retrieval-augmented generation (RAG) in which Claude summarizes each document concisely and then ranks each summary's relevance to a query. The summarization recipe in the Claude Cookbook has a part devoted to summary indexed documents, with further details and a code-based example:

https://platform.claude.com/cookbook/capabilities-summarization-guide

That one recipe helps with the digest-writing half of her plan too, because it contains a fully implemented, code-based example of using Claude to summarize contracts.